**Q: We're choosing internal advocates for our AI program. I assume we should stick to the enthusiasts and keep the doubters out?**

Keeping doubters out runs against Anthropic's Enterprise AI Transformation Guide, which includes skeptics because their questions reveal legitimate implementation concerns. The guide calls these advocates change champions and recommends identifying and empowering them at every organizational level, in addition to a steering committee. Besides skeptics, the group should include respected managers who influence their peers, technical experts who understand both legacy systems and AI capabilities, and early adopters enthusiastic about innovation. Champions should get additional training, direct access to leadership, and recognition that elevates their status while making their advocacy visible across the organization.